Permission-mode picks in Claude Desktop's Code sessions changed scope in v1.26832.0, released on 2026-08-06. After that version, a pick applied to the folder where the user made it. Previously, choosing a permission mode turned that choice into a machine-wide default rather than keeping it tied to one folder.